Hosting determines how many models can change effort mid-conversation on Microsoft Foundry. Per-message effort, the beta Messages API feature that does this with a `system` message, covers ten models when Foundry is hosted on Anthropic. The other hosting omits Claude Opus 5.6, Claude Fable 5.2, Claude Fable 5.1, Claude Mythos 5.2 and Claude Mythos 5.1, which leaves Claude Haiku 5.5, Claude Sonnet 5.5, Claude Sonnet 5.6, Claude Opus 5 and Claude Opus 5.5. That narrower list belongs to Microsoft Foundry (hosted on Azure).